Systems administrator Olena is extending an admin console. So far it handles one meeting room at a time, and now it must display and edit the profile that belongs to the account rather than to a single room. She needs the matching Zoom permissions.

The Zoom Rooms Account table in `granular-scopes.md` has them. That file is the granular OAuth scope reference of the partner-built Zoom plugin in Anthropic's knowledge-work-plugins repository, and a granular scope is the permission string for an API endpoint. Get Zoom Room account profile uses `zoom_rooms:read:account_profile`, and Update Zoom Room account profile uses `zoom_rooms:update:account_profile`. Each has `:admin` and `:master` variants:

```
zoom_rooms:read:account_profile:admin
zoom_rooms:read:account_profile:master
zoom_rooms:update:account_profile:admin
zoom_rooms:update:account_profile:master
```

The resource here is `account_profile`, which differs from the `room` resource that Olena's console used for an individual Zoom Room profile.